Changing `user_profile_id`, the customer user profile binding on an `anthropic_external_key` resource in the Anthropic Terraform provider, cannot be done in place: it replaces the key by destroying and re-creating it. The API refuses to delete a key that a workspace, active or archived, has as its `external_key_id`. For such a key the plan still shows a replacement, but the apply fails at the delete, and the key and the workspace stay as they are. For another user profile, declare another `anthropic_external_key` resource.